HIPAA-readiness is part of the Claude Enterprise plan. Eligible organizations can enable a HIPAA-ready configuration and accept a BAA (business associate agreement), and both steps are done from organization settings. The option depends on the organization being eligible, and it is available on self-serve as well as sales-assisted Enterprise plans.